**A pairing session: three escape hatches in the Anthropic Ruby SDK**

Two developers are extending a Ruby script that calls the Claude API.

**Mira:** I need to send a body field that isn't among the documented parameters of `messages.create`. Do I have to drop down to `net/http`?

**Tom:** No. Put it under `request_options:`. There are three slots, for the query string, the body and the headers, and they work on any endpoint.

```ruby
anthropic = Anthropic::Client.new
value = "example"
message = anthropic.messages.create(
  max_tokens: 1024,
  messages: [{role: "user", content: "Hello, Claude"}],
  model: :"claude-opus-5-6",
  request_options: {
    extra_query: {my_query_parameter: value},
    extra_body: {my_body_parameter: value},
    extra_headers: {"my-header": value}
  }
)
```

**Mira:** What happens if a key in there collides with a real parameter?

**Tom:** The `extra_` value wins and overrides the documented parameter with that name. That is a security matter, so only trusted input data goes into those hashes.

**Mira:** Suppose the response comes back with an undocumented field too.

**Tom:** Index the response object with a symbol: `message[:my_undocumented_property]`.

**Mira:** Last case. The whole endpoint is undocumented.

**Tom:** Call `request` on the client and spell out the HTTP pieces yourself.

```ruby
response = anthropic.request(
  method: :post,
  path: '/undocumented/endpoint',
  query: {"dog": "woof"},
  headers: {"useful-header": "interesting-value"},
  body: {"hello": "world"}
)
```

**Mira:** Why is that better than a hand-built HTTP call?

**Tom:** You keep what the client already does for you, such as authentication and retries.